After expanding from one region to three, a fleet-telematics company finds that its weekly Claude spending script reports roughly the same total as before. The driver-report summarizer runs on Claude Platform on AWS, and the script still makes a single call per endpoint.

That single call explains the flat line. On Claude Platform on AWS, each request to the Usage and Cost Analytics API covers the workspaces of one region only. The two new regions never entered the total.

The fix is to list every region the application code uses, then query each one: `GET /v1/organizations/analytics/usage` for token counts and `GET /v1/organizations/analytics/cost` for amounts in cents, over the same date range. The script adds the three regional results together to get the application's full figure.